The `Me` object in Common Room represents the currently authenticated user. According to the `Me` context guide in the partner-built Common Room plugin, part of Anthropic's knowledge-work-plugins repository on GitHub, fetching `Me` at the start of a session gives the LLM the context it needs for two jobs: personalizing its outputs and scoping its queries correctly. The plugin connects Claude to Common Room's MCP server.